Step 3 of the skill in Anthropic's single-agent-loop-kit repository, stored at `skill/steps/03-fold.md`, is titled "Fold a subagent into the main agent". It applies to any subagent whose verdict is `fold`. Under this step the subagent's knowledge is rewritten as a skill, its API calls become tools that the main agent calls directly, and the route that sent work to it is removed. Subagents are folded one at a time.